**Q: What makes a language model "large," and what can such a thing be used for besides chat?**

A large language model, abbreviated LLM, is an AI language model that has many parameters and is trained on vast amounts of text data. Models of this kind can perform a variety of surprisingly useful tasks: they generate human-like text, answer questions, summarize information and more. Condensing a long report is therefore as much an LLM task as replying in a conversation. Claude, the AI assistant for life and work built by Anthropic, is based on an LLM that was fine-tuned (trained further on additional data) and trained using RLHF, short for reinforcement learning from human feedback.